A recipe-planning startup runs an agent in a locked-down cloud sandbox, and a helper script in that sandbox calls Claude directly to tag ingredients. The script works today, so the developer wonders whether there is any reason to touch it.

There may be. In Claude Managed Agents (beta, header `managed-agents-2026-04-01`), the Claude API rejects some calls made by code in a `limited` cloud sandbox. Before December 14, 2026, the API still accepts many of the calls that fail from limited sandboxes. A successful response today therefore doesn't prove that the call is unaffected. The developer should check whether the script's call is among the Claude API calls that fail from limited sandboxes. If it is, the call should move out of the sandbox before December 14, 2026.